Phase 3, Risk Analysis, applies Skill 2 over about 3-5 days in the complete workflow of the scientific-problem-selection skill in Anthropic's Bio-Research plugin. It extracts all assumptions from the idea, categorizes them as biological or technical, scores each on risk (1-5) and time to test, identifies high-risk late-reading assumptions, designs go/no-go experiments and develops mitigation strategies. The outputs are a 2-page Risk Assessment Matrix, a complete assumption analysis table, the top 3 high-risk assumptions with mitigation plans, go/no-go experiment designs and a revised timeline with decision points.